An interface that shows users what an agent is doing between tool calls may go blank at times after a move to Claude Sonnet 5.6. The cause is a default of that model on the Claude API. Notes that run past a sentence or two are hidden, and their `thinking` blocks come back with nothing in them. These notes are progress updates, and getting the longer ones back takes setting the thinking display value to show them.